**Is there anything on the Claude API for custom tools that take minutes to finish, like a report build or a data export? Users stare at a frozen chat until the tool returns.**

That is what async tools are for. Instead of leaving the tool call unanswered until the work completes, your application replies immediately with a "running result" (a `tool_result` that says the work has started) and sends the tool's real output afterward, once it's ready. The agent doesn't have to go silent in the meantime.

Async tools are intended for custom tools whose work runs for minutes, and they need a model that supports them. Check the other Claude API features in your request first: some have limits when combined with async tools, and some aren't available with them.